The content calendar of the social-content-engine skill, in Anthropic's Small Business plugin, has one row per post under these columns:

| Date | Channel | Path | Theme | Asset type | Angle | Status |
|---|---|---|---|---|---|---|
| Jul 11 | Email | Text-only | Service plan renewal | Email body | "your plan renews Aug 1" | draft |

`Path` is the column that decides whether a row ever touches Canva. Before presenting, Claude is to tag every email row `Text-only`. Repurposed rows are tagged against the asset they come from, so nobody regenerates a design that already exists.